# How to write the HTTP layer of an MCP Streamable HTTP client

These steps cover a Model Context Protocol (MCP) client that uses Streamable HTTP at revision 2026-07-28. The MCP endpoint is the single POST path that the server provides, such as `https://example.com/mcp`.

1. **Send one message per POST.** Start a new HTTP POST to the MCP endpoint for every JSON-RPC message. Put exactly one request or one notification in the body. Never send a JSON-RPC response, because clients are forbidden to do so on this transport.

2. **Advertise both content types.** The `Accept` header must list `application/json` and `text/event-stream` together:

```http
POST /mcp HTTP/1.1
Host: example.com
Accept: application/json, text/event-stream
```

3. **Add the request metadata headers.** MCP requires its request metadata headers on each POST, in addition to the lines shown above. Revision 2026-07-28 does not define header requirements for POSTs that carry a notification.

4. **Branch on the response's `Content-Type`.** For a request, the server returns either `application/json`, which is a single JSON object, or `text/event-stream`, which is a Server-Sent Events (SSE) stream scoped to that request. A client that handles only one of them does not conform, so implement both paths.

5. **Skip comment lines while parsing SSE.** Any line that begins with a colon, for example `:\r\n`, is a comment with no event data. Servers are encouraged to emit such lines periodically as keep-alives on long-lived streams, particularly the `subscriptions/listen` response stream. The client must ignore them and must not treat them as malformed input.